# Decision guide: writing a Claude Code Action v1.0 workflow

Four choices come up when configuring v1.0 of Claude Code Action (`anthropics/claude-code-action`), the action that runs Claude Code on GitHub pull requests and issues.

**Should Claude respond when someone mentions it?**
If so, leave out the `prompt` input. Without a `prompt`, an @claude mention puts the action in interactive mode, where it waits for mentions, responds to them and creates tracking comments with progress. When there is no `prompt` and no mention, the action does nothing.

**Does your `prompt` need to identify a pull request?**
GitHub context variables are available in the prompt. For consistency, the migration guide recommends its standard format:

```yaml
prompt: |
  REPO: ${{ github.repository }}
  PR NUMBER: ${{ github.event.pull_request.number }}

  Review this PR for security issues
```

**Do you want to add to Claude Code's built-in system prompt or replace it?**
Both options are flags in `claude_args`, the input for Claude Code CLI arguments. To keep the built-in prompt and add your own text, use `--append-system-prompt`; this is also where a v0.x `custom_instructions` value goes. Choose `--system-prompt` only if you want the entire default prompt replaced.

```yaml
claude_args: |
  --append-system-prompt "Follow our coding standards"
```

**Are you using a cloud provider?**
AWS Bedrock needs `use_bedrock: "true"`, and Google Vertex AI needs `use_vertex: "true"`. In both cases the model is passed through `claude_args`. The migration guide's examples are `--model anthropic.claude-4-0-sonnet-20250805-v1:0` for Bedrock and `--model claude-4-0-sonnet@20250805` for Vertex AI.